`limit` and `page` control pagination on the Claude API's `GET /v1/organizations/analytics/connectors` (Get Connector Usage; Claude Enterprise plan, `read:analytics` scope). `limit` sets the number of results per page, from 1 to 1000, with a default of 100. `page` takes the opaque cursor found in a previous response's `next_page` field.

```
GET /v1/organizations/analytics/connectors?date=2026-06-10&limit=500&page={next_page}
```